The integration tests for an inventory-forecasting product create a fresh runtime setup for a Claude agent on every run. The author wants the teardown step to remove each one, and needs to know when removal is allowed.

Claude Managed Agents calls that setup an environment, and sessions (runs of an agent) reference it by ID. An environment can be deleted only if no sessions reference it. In the Anthropic Go SDK the call is `client.Beta.Environments.Delete`:

```go
_, err = client.Beta.Environments.Delete(ctx, environment.ID, anthropic.BetaEnvironmentDeleteParams{})
if err != nil {
    panic(err)
}
```

The teardown should run this only once that condition holds. For an environment that sessions still reference, the SDK also has `client.Beta.Environments.Archive`, which makes the environment read-only and lets existing sessions continue.